Allowing the Claude Desktop package is only part of the application control work on a Windows fleet for Claude for Government, because conversations, tasks and Code sessions run through a separate executable. Where endpoint security software uses path-based rules, or where App Control for Business or AppLocker executable rules are in force, that executable needs to be allowed by publisher too. The file in question is the Anthropic-signed agent helper, `claude.exe`.